Creation time can be read from the IDs that a self-hosted Claude Managed Agents server attaches to model calls, but names and content cannot, because the IDs hold none. They allow Anthropic to attribute usage at the level of a session, an agent, or an environment. The server sends them only when the Claude API is the inference provider, the service answering model calls, in the headers `anthropic-managed-agents-session-id`, `anthropic-managed-agents-agent-id`, and `anthropic-managed-agents-environment-id`.